**We run Claude Platform on AWS. What URL shows a workspace's rate limits, and where does the region go?**

The region goes in the hostname. On Claude Platform on AWS, send a GET request to this address for List Workspace Rate Limits, a beta endpoint of the Claude API:

```
https://aws-external-anthropic.$AWS_REGION.api.aws/v1/organizations/workspaces/$WORKSPACE_ID/rate_limits
```

Replace `$AWS_REGION` with your AWS region; it sits between `aws-external-anthropic.` and `.api.aws`. Replace `$WORKSPACE_ID` with the ID of the workspace whose limits you want. Everything from `/v1/organizations/` onward matches the path used at `api.anthropic.com`. The same region value appears again in the request's SigV4 signing option for curl, `--aws-sigv4 "aws:amz:$AWS_REGION:aws-external-anthropic"`.